For every new course it launches, a coding bootcamp gives the instructors a separate area for building grading helpers on the Claude API. Today a staff engineer sets up each area and each instructor by hand in the Claude Console.

Those areas are workspaces. Every Claude Console organization has a default workspace, and an added workspace can have its own members and its own spend and rate limits. The Admin API manages both the workspaces and the members of a Claude Console organization from code, so the setup can become a step in the course-launch pipeline.

The engineer starts with a Console Admin API key, which only admins create, and then has the pipeline call the Admin API. It should account for two layers of roles: each member holds one organization role, such as admin or developer, plus a role in each workspace they can use.